**Q: Slack plugin standup: how does it know who I am?**

It asks Slack. In the partner-built Slack plugin in anthropics/knowledge-work-plugins, the first step of the `standup` command tells Claude to call the tool `slack_read_user_profile` with no `user_id`. Called that way, the tool gets the current user's profile information, including the user ID and display name. Both values are needed later in the command. The user ID goes into the message search filter `from:<@USER_ID>`, and the display name goes into the heading of the finished update, `*Standup for <display name> — <today's date>*`.